An intern at an events agency has created a Zoom meeting from code and holds the link that attendees would click. She wants the meeting to appear inside the agency's own event page, and her first idea is to hand that link to the embedding library.

The link is the `join_url`, and the library is the Zoom Meeting SDK. The Zoom plugin, a partner-built Claude plugin in Anthropic's knowledge-work-plugins repository, says in its REST API skill that developers usually do not "feed join_url into Meeting SDK". They use the meeting number plus the SDK signature.

The two serve different routes into a meeting. The `join_url` is for participants using Zoom clients or web join links. For the embedded route, she takes the meeting's `id` as the `meetingNumber`, generates the Meeting SDK signature server-side, sets `role` to 0 to join, and adds the passcode if required.